# Which restart action clears denied content? An Inference hooks comparison

Claude Code, Cowork and Claude Tag each have an action that looks like "try again". After a denial from Inference hooks, the Claude Enterprise feature that sends governed prompts to your organization's AI security server for an allow or deny verdict, those actions have different results. The test for each is whether the denied content is still in what the app sends next. Requests contain the full conversation, so a server that evaluates the whole transcript blocks every follow-up that still includes the content, or a file that Claude would read again.

| App | Action | What to know |
| --- | --- | --- |
| Claude Code | `/rewind` | Select the prompt that first brought the content in, choose **Restore conversation** if asked, then edit or clear the returned prompt. |
| Claude Code | `/clear` | Starts over. |
| Cowork | Edit the denied message | Applies when it is your latest message. Attached files are resent. |
| Cowork | **Restart from here** | Resends the whole message unchanged, denied content included. |
| Cowork | **New task** | The choice when the content is in a file or an earlier message. |
| Claude Tag | `@Claude !restart` | Edit the denied Slack message first, or delete it if it is a reply. |

Two details are easy to miss. In Claude Code, the rewind target is the prompt where the content first entered, which may be earlier than the prompt that was blocked most recently. In Claude Tag, `@Claude !restart` is sent on its own in the place where Claude was answering, either that thread or the channel's top level. A restarted session rereads the messages still in Slack, so restarting before the edit or deletion brings the denied text back in.